**Runbook: taking the advisor off an agent in Claude Managed Agents (beta)**

Use this procedure when an agent should stop consulting its advisor, the model its primary thread asks for mid-turn guidance. Cost is one possible reason: consultations bill at the advisor model's rates, and their tokens are visible in the advisor thread's usage and the session's totals, so review those figures first.

**Step 1. Check the `type` of the agent's `multiagent` block.** The procedure depends on it.

**Step 2a. The type is `multiagent_20261001`.** Update the agent with an explicit disable:

```json
{"multiagent": {"type": "multiagent_20261001", "advisor": {"type": "disabled"}}}
```

Omitting the `advisor` member removes nothing. An update without it leaves the advisor in place.

**Step 2b. The type is the older `coordinator`, and `agents` has other entries.** Send the `multiagent` block again, keeping the `coordinator` type, with every entry of the `agents` list except the advisor's.

**Step 2c. The type is `coordinator`, and the advisor is the only entry.** Clear the block:

```json
{"multiagent": null}
```

**Warning.** The body from step 2a must not go to a `coordinator` agent. Changing the type replaces the entire block, with two effects:

- The `agents` list is dropped, so the agent loses the roster it delegated to.
- `subagents` and `workflows` fall back to their defaults, and both defaults are on.

An agent that had only an advisor would therefore come out with subagents and dynamic workflows enabled. Moving an agent from `coordinator` to `multiagent_20261001` is a separate change with its own procedure, so keep it out of a removal ticket.